**Our directory deactivated a departing Primary Owner, yet she's still active in Claude for Government. Is the sync broken?**

Probably not: provisioning refuses this on purpose. It won't deactivate or demote a Primary Owner. To get the deactivation through, change her role on the Users page first. If she is the only Primary Owner, make someone else Primary Owner before doing that. Then have your directory send, or resend, the deactivation.

Two other refusals exist. Claude for Government provisioning won't deactivate your tenant's only active tenant administrator, and it can also decline to deactivate a user whose account isn't yet linked to your directory.